**Writing the plumbing for custom tools in Claude Managed Agents is getting tedious. Does the Python SDK have anything that executes them and posts results back?**

Yes, the session tool runner, created with `client.beta.sessions.events.tool_runner`. It takes over three jobs: running the custom tool calls that are allowed, sending their results to the session, and reconnecting. You give it the session ID and your tool functions:

```python
from anthropic import AsyncAnthropic, beta_async_tool

@beta_async_tool
async def run_tests(test_path: str) -> str:
    return "All 42 tests passed."

client = AsyncAnthropic()
runner = client.beta.sessions.events.tool_runner(session.id, tools=[run_tests], max_idle=None)
```

`runner.until_done()` drives it. Confirmations and the agent's messages fall outside its work, so run it beside your own event loop, and use the latest SDK version.